Amazon Bedrock, the platform that is listed separately from Amazon Bedrock (bedrock-runtime), has classifier refusals available in Claude's Messages API. A classifier refusal is a normal response with `stop_reason` set to `refusal`, returned when a safety classifier declines a request. Eight models have the feature on Amazon Bedrock: Claude Fable 5.1, Claude Mythos 5.1, Claude Fable 5, Claude Mythos 5, Claude Opus 5.5, Claude Opus 5, Claude Sonnet 5.5 and Claude Haiku 5.5.